A permission granted by an RBAC Role can target five kinds of thing, tagged `organization`, `connector_tool`, `connector_scope`, `connector` or `all_connectors`. These kinds do not share one set of identifier fields, so code that reads a permission has to check the tag first to learn which identifiers to expect. In the Claude API's List RBAC Role Permissions response, that tag is the `type` inside the permission's `resource` field, a tagged union. The endpoint is beta, and Claude Enterprise organizations are the only ones with access to it.